**Q: Does the Bio-Research plugin check my risk scores against published work, or are they just my gut feeling?**

Published work is part of the process. Phase 7, Literature Validation, of the risk assessment skill in Anthropic's Bio-Research plugin tells Claude to search PubMed to help calibrate risk assessments. The searches cover four things:

- **Precedents:** whether anyone has done something similar, which reduces technical risk.
- **Biological evidence:** what is known about the system, which informs biological risk.
- **Technical benchmarks:** how well the methods work in practice.
- **Adjacent successes:** whether anyone has solved related problems.

Claude is also told to ask you which searches would help calibrate risk, whether particular papers informed your assumptions, and whether there are technical benchmarks to look up.